Logging out of all active sessions, done from Settings > Account on the web version of Claude, takes effect immediately. It signs your Claude account out on every device where you were logged in. That includes web browsers, mobile devices, desktop applications, Claude Code, and Claude in your tools, such as Claude in Chrome and Claude in Slack. API keys are not affected.